Inference hooks in Claude Enterprise ask an AI security server, run by the organization or its security vendor, for an allow or deny verdict on each governed prompt. A deny verdict has two effects. The request never reaches the model, and the person who submitted it is shown the reason that the server gave for the denial.